After two weeks of leave, a mobile developer opens Claude Code, sees that it has updated, and wants to know what she missed. Her habit is to open a browser and scroll a long page hunting for the word "sandbox."

The command for this inside Claude Code is `/changelog`. Version 2.1.345 (December 10, 2026) renamed `/release-notes` to `/changelog`, which shows what's new since the last update and can be searched. She types it at the prompt:

```
/changelog
```

From there she can read the entries that arrived since she last updated and search them for the topic she cares about. The old name was not removed: `/release-notes` still works, so the tip in her team's onboarding notes remains valid even before anyone edits it.